**Where did the document's tokens go on the first call?**

A developer sends a long agreement in a `cache_control`-marked system message to the Claude Messages API, then notices that `input_tokens` is surprisingly small. That is expected on the first request: the field counts only the user message. Nothing was read from the prompt cache yet, so `cache_read_input_tokens` shows 0. The instructions and the agreement, meaning the whole system message, are counted as a cache write under `cache_creation_input_tokens`.